**Worked Example: Whose Model Writes a Result in a Teable Project?**

Suppose a user has added the Teable plugin, made by Teable and listed in the Claude marketplace, and has a Teable project containing a table with an AI field and an automation with an AI step.

*Looking around.* From Claude, the user browses the project's tables and fields, then queries some records. Both actions are among the plugin's listed abilities, as are creating, updating and deleting records.

*Asking a question in SQL.* The user runs a SQL query. The plugin's SQL is read-only. The plugin can also reach the rest of the Teable API and build Teable apps locally with the `teable` CLI (command-line interface).

*Working with the automation.* Automations are among the things handled by teable-assistant-ops, a component that operates Teable projects through the `teable` CLI. Its scope also includes tables, fields, views, records, SQL queries, headless routines and apps. One condition applies: the user's environment must be able to run shell commands.

*Reading the AI output.* The user now looks at what the AI field and the automation's AI step produced. According to the plugin's listing, these results do not come from Claude. AI fields, routines, App Builder and the AI steps in apps and automations run on AI models that Teable operates. In the listing's words, "Teable's models, not Claude, write those results."

In this example, then, the user reached the project from Claude, while the content of the AI field and the output of the AI step were written by models that Teable operates.